**Q: I'm new to sales pipelines. If a deal has no last-activity date, I assume it's simply new and nothing to worry about?**

The "Absent is not zero" file in Anthropic's Small Business plugin warns against that assumption under the heading "Empty is not fresh." It says a record with no activity date has never been touched, which makes it the worst case rather than the healthiest. There is a second trap: date comparisons silently exclude empty fields, so the records in most trouble fall out of the very list built to find them. The file tells skills to rank an absent date above the oldest date and to give it a different name.